**Test this connection**, in the in-app configuration window for Claude Desktop on 3P, sorts a remote managed MCP server's tools into three groups in Claude Desktop 19.28495.1 or later: **Read-only tools**, **Write/delete tools**, and **Other tools**. The grouping follows how the server marks its tools. Picking **allow**, **ask**, or **blocked** beside a group writes one row per tool into `toolPolicy`, the entry's tool permission rules. The rows cover the tools that the server lists at that moment.